**Q: Risks and dates in a /sprint-planning plan: what gets tracked?**

The template in the `/sprint-planning` skill, part of Anthropic's product-management plugin in anthropics/knowledge-work-plugins, has a table for each. The risks table records every risk with its impact (what happens) and its mitigation (what to do about it):

```markdown
| Risk | Impact | Mitigation |
|---|---|---|
| [Risk] | [What happens] | [What to do] |
```

The key dates table covers four events: sprint start, a mid-sprint check-in, sprint end with its demo, and the retro (the team's retrospective). Each event has a `[Date]` placeholder beside it.